**The parts of a message exchange in the Anthropic Java SDK**

Four steps take a Java program from nothing to printed text from Claude: obtain a client, describe the request, send it, and read the reply.

The client comes first. `AnthropicOkHttpClient.fromEnv()` is the default way to get one. It takes credentials from `ANTHROPIC_API_KEY`, `ANTHROPIC_AUTH_TOKEN` or an `ant auth login` profile, which keeps the key out of the code and makes it the preferred choice for local development.

The request is a `MessageCreateParams` object, assembled with a builder that receives the model, a token limit and a user message. Passing it to `client.messages().create(params)` returns a `Message`. Both types are imported from `com.anthropic.models.messages`.

```java
import com.anthropic.client.AnthropicClient;
import com.anthropic.client.okhttp.AnthropicOkHttpClient;
import com.anthropic.models.messages.Message;
import com.anthropic.models.messages.MessageCreateParams;

AnthropicClient client = AnthropicOkHttpClient.fromEnv();

MessageCreateParams params = MessageCreateParams.builder()
    .model("claude-opus-5-6")
    .maxTokens(16000L)
    .addUserMessage("Name three rivers in Europe.")
    .build();

Message response = client.messages().create(params);

response.content().stream()
    .flatMap(block -> block.text().stream())
    .forEach(textBlock -> System.out.println(textBlock.text()));
```

The model argument here is a plain string that selects Claude Opus 5.6. The SDK also has typed `Model.*` constants, but they lag behind model launches. The `.model(String)` overload has no such gap, because it works for every model id.

The reply is read as content blocks, the pieces returned by `response.content()`. In the final statement, `flatMap(block -> block.text().stream())` passes the text blocks along and drops the others. Each remaining block gives up its string through `textBlock.text()`, and `System.out.println` writes it out.